A junior accountant sees a wallet whose ledger shows 3 tokens fewer than the chain does. Before closing the difference with a single entry, he asks whether the entry will carry a negative amount.

It won't. The `tres-recon-gaps` skill in the TRES Finance plugin for Claude Code defines `gap` as `calculatedBalance − historicalBalance`, so his gap is −3. For a one-time plug, made with the `createPlug` mutation, the skill separates size from sign:

```js
Math.abs(gap)                    // amount
gap > 0 ? "INFLOW" : "OUTFLOW"   // direction
new Date().toISOString()         // timestamp
```

His plug therefore has an `amount` of 3 and a `direction` of `"OUTFLOW"`, whereas a positive gap would produce `"INFLOW"`. The `timestamp` is the current time in ISO format. The skill builds the `hash` argument from the pattern `plug_<assetId>_<walletId>_<timestamp_ms>`, which joins the asset, the wallet and a millisecond timestamp.